After a presentation that went well, Lucía, the named maintainer sponsor of a Model Context Protocol (MCP) proposal, is tempted to jot down who nodded and call it decided. MCP's SEP-3398, accepted on 2026-10-14, asks her for a recorded vote instead. As the maintainer acting for the sponsoring group, she opens it in the maintainer Discord server once the presentation is over, sets it to run seven calendar days, and links the voting record from the SEP PR, the proposal's pull request.

Her record states three things: which revision of the proposal is under vote, when voting closes, and who may vote. Eligible voters are the current Core Maintainer group as recorded at the moment voting opens. Lead Maintainers are part of that list, and emeritus members are left off it. The period is shortened only for emergency votes under hard freeze.